In certain Claude Platform organizations, a workspace shows its **Encryption key** setting only once **Standard data retention** is selected for it on the Claude Console's Data retention page. The same organizations are asked to click **Accept** on the data retention terms following **Save**. Both actions belong to attaching a customer-managed encryption key (CMEK), such as a Google Cloud KMS key, which is a permanent change. They apply to organizations with legacy zero data retention (Legacy ZDR).